**Built-in rendering to HWND and NSView**

Having the SDK paint video directly into an HWND (Windows) or an NSView (macOS) is possible on those two systems only. The feature that does this in the Zoom Video SDK is the Canvas API. YUV420 frames, by contrast, are available on all three desktop platforms through the Raw Data Pipe. The platform comparison in the Zoom plugin's Linux Video SDK guide, published in Anthropic's knowledge-work-plugins repository, lists Windows and macOS as supporting both mechanisms and Linux as supporting the Raw Data Pipe alone.